A podcast producer and a support trainer both say they need "Zoom transcripts," yet they mean different things. The producer has a folder of recorded interviews to turn into text. The trainer wants the audio and words from a meeting while it is still going on.

The `zoom-general` skill in the partner-built Zoom plugin for Claude (Anthropic's knowledge-work-plugins repository) sends them to different skills, based on whether the media is live or already exists as a file.

- For access to live audio, video and transcripts from Zoom meetings, the skill to use is `zoom-rtms`. This is the trainer's case.
- For transcribing uploaded or stored media with AI Services Scribe, the skill to use is `scribe`. This is the producer's case.

Both routes appear in the "Choose Your Path" table of `zoom-general`, which pairs each "I want to..." goal with a skill.